**Code review: a support bot on Claude Managed Agents (TypeScript, cloud environment)**

The pull request uses the SDK's session tool runner, the helper that executes custom tool calls in the application's own process. The bot has two custom tools, `create_ticket` and `lookup_order`, and real customers will use it.

**Remove the agent toolset from the runner.** The change passes the runner the prebuilt agent toolset alongside `create_ticket`. This session runs on a cloud environment, where that is never correct: commands meant for the sandbox would also run on our server. Meanwhile `lookup_order` was left off. The runner should receive each custom tool this client answers, so add it.

**Take the API key out of the sandbox.** A setup step writes our API key to a file the agent can read. The runner goes by whichever confirmation arrives first for a call and doesn't care about the sender. With the key in hand, the agent could approve a call it made itself.

**Make `create_ticket` safe to repeat.** If our process dies while a tool is running, the runner executes that tool again. As written, a crash partway through would leave two tickets. Have the tool check for an existing ticket for the same request before creating one.

**Reconsider the runner altogether.** `create_ticket` is set to `always_ask`. For a client with real users, the runner is the recommended route only when no call needs approval. With `always_ask` or `auto`, we should build from the TypeScript reference custom tool loop instead.